When a paper seems misplaced on a literature map from Claude, perhaps sitting inside one camp when it really connects two, the fix is to say so in the conversation. Ask Claude to treat the paper as a bridge between the camps and to show how the tension lines, which mark disagreements between groups, change as a result. Claude then redraws the map around the corrected boundary.